hubspot-forms-and-lead-capture belongs to HubSpot Skills - Automations.app, a plugin in the Claude marketplace made up of Agent Skills for HubSpot. The skill performs an audit, and its listing names four subjects: HubSpot forms, lead capture conversion, consent fields, and campaign source mapping. It is one of three listed skills described as audits, together with hubspot-campaign-attribution and hubspot-crm-data-quality.